For an analysis tool her lab wrote, a research software engineer needs PySide6 on her Mac. Claude tries `pip`, which fails with `Operation not permitted`, and she considers installing the package herself in a terminal.

Claude Science (beta) has a direct fix. With **Run directly on this Mac** or remote control, Claude's code runs inside a sandbox, and the sandbox blocks some file names that Mac apps use in order to help protect the Mac. That can prevent `pip` from installing a package, and PySide6 is one example.

When this happens, she asks Claude to add the package with its packages tool in place of `pip`, with a request such as "Add PySide6 with your packages tool." The same request applies to other packages that `pip` can't install with this error on a Mac.